**Q: How do I tell whether we vet customers for ZDR ourselves or they go to Anthropic? And if it's Anthropic, what happens?**

A: It depends on what Anthropic told you. If Anthropic said that your customers, called end customers, apply to it directly for zero data retention (ZDR) on Covered Models, you use the end-customer application path on Claude Platform. Your part is to send each one an enrollment link. The end customer opens the link and applies in the Verification Portal at portal.anthropic.com. Anthropic then reviews the application, and that can take several weeks. If instead you check and mark end customers yourself, this path isn't yours; that arrangement follows a separate route for checking which end customers are eligible.